Some plant systems close every stop when a shift ends, so a recorded end time does not prove that a machine came back. To allow for this, the Claude for Manufacturing plugin from Anthropic reads last night's final stop as still open if its end time is readable and it lasted an hour or more on a single machine. An end dated over a year in the future is likewise read as open, and there it does not matter whether machines share the stop. Both rules live in `pulse_compute.py`, the morning-plant-pulse skill's compute engine.